DataGrail's Claude plugin, built to automate privacy operations tasks, lists seven tools for assessments, inventory and risk:

- `search_assessment_templates`
- `search_assessments`
- `get_assessment_context`
- `search_inventory`
- `search_risks`
- `search_processing_activities`
- `add_system`

The plugin also has a tool named `submit_product_feedback`. These eight names are a third of the 24 tools shown on DataGrail's listing in the Claude marketplace.